**Getting a new Zoom app started**

A developer who wants to build a Zoom app needs a Zoom account first, because the process opens with visiting marketplace.zoom.us and signing in there. Once signed in, the developer clicks **Develop** and then **Build App**, picks an app type, and finishes by configuring the app's settings. This sequence is the "Getting Started" procedure for the Zoom App Marketplace, as given in the Marketplace reference of the partner-built Zoom plugin for Claude in Anthropic's `knowledge-work-plugins` repository.